`multiagent_20261001` is the `multiagent` type used to enable dynamic workflows in a Claude Managed Agents config:

```
multiagent: {type: "multiagent_20261001", workflows: {type: "enabled"}}
```

The feature is for a job that uses more than one agent or has many pieces, for example reviewing hundreds of documents, cross-checking many sources or repeating one step across many items. A line in the system prompt states which kinds of tasks call for a workflow run. Every agent in a run uses tokens, so the session needs a budget.